`sandbox.allowUnsandboxedCommands`, set to `false` in `~/.claude/settings.json`, turns on Claude Code's strict sandbox mode:

```json
{
  "sandbox": {
    "allowUnsandboxedCommands": false
  }
}
```

Strict sandbox mode turns off unsandboxed retries, in which Claude asks to rerun a command outside the Bash sandbox, such as after it fails. The setting doesn't confine everything. Commands listed in `sandbox.excludedCommands` and commands you type after `!` can still run outside the sandbox.